Long-haul driver Renée parks for the night in a town she doesn't know. Her habit is to look up the street name and type it into Claude before asking where to eat.

Claude on Android can use her phone's location instead, to suggest nearby places and services. She asks, "What restaurants are near me?" If she hasn't already granted location access, Claude requests it. Claude then gives suggestions based on where she is, and she can view them on a map and get navigation directions. A request such as "Find nearby parks for jogging" works the same way the next morning.

Her plan matters here. Using Claude with Android apps is supported on all Claude plans, but members of Team or Enterprise plans can't access the location tool at this time.